When the Claude Desktop app or a self-hosted environment runner launches a Claude Code session, most variables already present at startup keep their values, and a matching entry in the `env` setting is ignored. Administrators retain some control in Desktop's local **Code** tab sessions, where managed settings from an admin source can override some of these variables. `CLAUDE_CODE_AUTO_COMPACT_WINDOW` is one of them. Certain TLS trust variables, `NODE_EXTRA_CA_CERTS` among them, join that group from Claude Code v2.1.314 onward.